After the holiday rush, Fatima counts the shelves of her ceramics studio and finds that her online stock numbers are off. She has also stopped making one mug, dropped two glaze colors, and finished with her winter grouping of gifts. Her shop runs on GoDaddy, and she wants to tidy all of this up from a conversation.

The GoDaddy plugin for Claude has tools named for both kinds of cleanup. For store inventory, it includes `adjust_store_inventory` and `commit_store_inventory`. For archiving, it includes four tools:

- `archive_store_collection`
- `archive_store_product`
- `archive_store_variant`
- `archive_store_variants`

The archiving names refer to a collection, a product, a single variant and several variants, the same kinds of items on Fatima's list. Managing an existing storefront through the plugin is offered to people who are already GoDaddy customers.